**Data model note: storing Claude API user profile IDs (Python SDK)**

A user profile identifies one end customer of a product built on the Claude API. Three properties of the `/v1/user_profiles` endpoints shape where its ID lives in your database.

*One ID per customer.* A company that is your customer gets a single profile, however many of its employees sign in. The column belongs on the company record, not on the table of individual people.

*Written once.* `POST /v1/user_profiles` returns an ID starting with `uprof_`, and the call isn't idempotent. Save the ID as soon as it comes back, and check the column before creating.

*Type follows the commercial relationship.* A customer that buys API access from you gets `access_type: "passthrough"`. For a customer that uses your product, omit the field, and the default `application` applies.

The company below uses the product, so no `access_type` is passed. The `company` object and `db` are the application's own.

```python
if company.profile_id is None:
    profile = client.user_profiles.create(
        name=company.name,
        external_user_details={"reference_id": company.id},
    )
    company.profile_id = profile.id
    db.save(company)

message = client.messages.create(
    model="claude-opus-5-6",
    max_tokens=16000,
    messages=[{"role": "user", "content": "Hello"}],
    user_profile_id=company.profile_id,
)
```

The stored ID must accompany every request made for that company. Over raw HTTP it is the `anthropic-user-profile-id` header; the SDKs and the CLI offer a `user_profile_id` argument, cased in each SDK's style. Amazon Bedrock differs: the ID is a top-level `user_profile_id` field in the body, and it should be sent only to models and endpoints that take it, because others can return a 400.